**What security edits do pre-upgrade config files need before I roll back self-hosted Claude Managed Agents?**

Four, because those files can give back access that you took away later:

- **Sign-in issuers:** Set `auth.issuers` to its current value. With the old value, one person might be able to pass as another.
- **Removed access:** Delete anything the new files don't allow, for example a group's role or an allowed host.
- **Credentials:** Update each one that you replaced during the upgrade or after it.
- **Egress gateway:** If you turned it on after upgrading, turn it on in the old files as well. If you don't, sandboxes regain the network access they had earlier.